If an install of an MCP tunnel in Claude Enterprise starts failing requests right after someone tidied the tunnel's certificates, check whether the certificate authority (CA) that the install uses was the one revoked. A revoked CA breaks all installs that depend on it from that instant. Service comes back in one of two ways: you put a replacement CA on the install, or an Owner of the organization adds the revoked CA again.